July 24, 2026 was the deadline given to developers whose Claude API requests paired `speed: "fast"` with `claude-opus-4-7`. Once removal took effect, those requests would fail with an error, so the advice was to move to fast mode for Claude Opus 4.8. The deadline came from the deprecation of fast mode for Claude Opus 4.7, announced on June 25, 2026.